Writing an assistant turn yourself and sending it as the final item of the conversation can trigger a 400 error on Claude Opus 5.6 (`claude-opus-5-6`). Code migrating from Claude Opus 4.5 or Claude Opus 4.1 is especially worth checking, because rejection of this technique is among the changes from those models. The place to look is the end of `messages`, or `Messages` in C# and Go. The technique to remove from the Messages API request is known as prefill.